**When users have to take a PDF answer on faith**

Someone who reads an AI-generated answer about a PDF often just has to believe that the model read the file correctly. That reliance on faith ranks among the largest difficulties in using PDFs with Claude. The remedy is to reveal the exact origin of information inside the documents that were provided, so the reader does not have to guess what an answer rests on. The Claude feature that does this is called citations, and it can be used when sending PDFs to Claude on Amazon Bedrock.